# Worked example: exporting a very large local session transcript

An export job reads a transcript page by page from the Compliance API using `GET /v1/compliance/apps/sessions/local/{session_id}/messages`. Local sessions run on users' machines, and their endpoints count only against the shared limit of 600 requests per minute per parent organization. The remote session endpoints, for cloud sessions, differ: they carry a second budget for the parent organization on top of the shared one.

Partway through, one page returns a 429 of type `rate_limit_error` with this message:

```text
Too many large session transcripts are being read at once. This is not a limit on your organization. Retry this request after the number of seconds in the retry-after header.
```

**Identify it.** The job ignores the wording, which might change, and reads `error.details.error_code`. The value is `transcript_read_server_busy`. Status and type alone could not have separated this from a real rate-limit 429.

**Interpret it.** The organization has exceeded neither the shared limit nor any other budget. This endpoint alone returns the error, for pages of very large sessions, and it might occur with either `order` value.

**Retry it.** The job sleeps for the seconds in `retry-after` and resends the request unchanged, with the same `page` value. Had the failure hit a request with no `page`, the retry would also omit it. A second busy response gets the same treatment. If `retry-after` were missing, the job would wait 1 second and double the delay up to 60 seconds. Recurrence across runs goes to the Anthropic representative with the `request-id` response header.

**A later 503.** The job backs off and retries, as for most 503s. It also flags repeats, because a small set of local session 503s depend on an organization's settings or encryption key rather than on load.